# Design note: per-platform settings for a Messages API client

**Goal.** One internal HTTP client should call the beta Create a Message endpoint (Messages API) on four cloud platforms in addition to the direct Claude API: Claude Platform on AWS, Google Cloud (Anthropic managed), Microsoft Foundry and Google Cloud (Google managed). Anthropic's sample requests vary by URL and by authentication, and one platform relocates the model and the API version. The client therefore keeps those items in a per-platform profile.

**Decision 1: the workspace ID has no fixed location.** The Claude Platform on AWS sample sends it as a header, `anthropic-workspace-id: $ANTHROPIC_AWS_WORKSPACE_ID`, next to `anthropic-version: 2026-10-21` and `Content-Type: application/json`. Anthropic-managed Google Cloud writes it into the URL path after the Google Cloud project:

```
https://claude.googleapis.com/v1/projects/$ANTHROPIC_GOOGLE_CLOUD_PROJECT/locations/global/workspaces/$ANTHROPIC_GOOGLE_CLOUD_WORKSPACE_ID/invoke/v1/messages
```

The AWS profile adds a header, and the Google profile fills a URL template.

**Decision 2: the credential header name is configurable.** The Microsoft Foundry sample authenticates with `api-key: $ANTHROPIC_FOUNDRY_API_KEY`. The Foundry profile sets that header, sends `anthropic-version: 2026-10-21`, and leaves `"model": "claude-opus-5-5"` in the body.

**Decision 3: version placement is a switch with two values.** Three of the four profiles, Claude Platform on AWS, Anthropic-managed Google Cloud and Microsoft Foundry, send the version in the `anthropic-version` header. The profile for Google-managed Google Cloud omits that header and inserts a field into the JSON body:

```json
{"anthropic_version": "2026-10-21"}
```

The header name uses a hyphen and the body field uses an underscore, so the client stores both spellings.